Eight minutes after a write to the 5-minute prompt cache, a request found nothing to read and rewrote its 10,000-token system prompt in 12 of 12 trials. Those trials, from October 20, 2026, covered Claude Haiku 5.5, Claude Sonnet 5.5, Claude Opus 5.5, and Claude Fable 5.1. Adding one request at the 4-minute mark changed the outcome, and the entry remained fully readable at 8 minutes. The added request read the full entry, produced no output, and made no cache write. It was a Claude API request with `max_tokens: 0`.